The two message-formatting rules for parallel tool use in the Claude API apply to the user message that answers a turn with several tool calls. First, every tool result is returned in that single user message. Second, each `tool_result` block is placed ahead of any text content in it. Following both keeps parallel calls working as the conversation continues.

```json
{
  "role": "user",
  "content": [
    {"type": "tool_result", "tool_use_id": "toolu_01", "content": "2:30 PM PST"},
    {"type": "tool_result", "tool_use_id": "toolu_02", "content": "5:30 PM EST"},
    {"type": "text", "text": "Please list the earlier time first."}
  ]
}
```